**Q: My shell alias for Claude Code still passes `--enable-auto-mode`, because auto mode doesn't work without that flag. Right? I'm a Max subscriber.**

That belief is out of date. Claude Code 2.1.111, released April 16, 2026, removed the requirement: auto mode no longer needed the `--enable-auto-mode` flag from that version. If `claude --version` reports 2.1.111 or later, your alias doesn't need the flag for auto mode.

The same release also matters for your plan. It made auto mode available to Max subscribers, with a condition on the model: the availability it announced applied when using Claude Opus 4.7.